**Rechecking a tool's schema after an MCP request is rejected**

A tool's `inputSchema` determines which `Mcp-Param-*` headers a Model Context Protocol (MCP) client sends, and that schema may have changed since the client last read it. The recommended (SHOULD) recovery on the Streamable HTTP transport, protocol version 2026-07-28, has two steps: request `tools/list` to look for schema changes, then send the original request again with the right headers. This applies when the server refused the request because required `Mcp-Param-*` headers were absent or differed from the body, a rejection reported as a `HeaderMismatch` error.